# Troubleshooting: a linked customer's program isn't taking effect

**Symptom.** Your platform sends user profile IDs, which identify each end customer, on Claude requests. A customer says Anthropic's Verification Portal showed **Profile linked**, yet the program they expected doesn't seem to apply.

**Is their organization approved?** The link only ties the user profile to the customer's Anthropic organization and grants no approval. A program reaches requests with that profile's ID when the organization has been approved for it.

**What does `programs` report?** Retrieve the user profile and inspect the program's key in `programs`. An object with `status` set to `active` means the program applies, while `pending` and `rejected` mean it doesn't. A `null` value indicates that Anthropic has no status for it. If the whole field is `null` values, one explanation is that programs aren't enabled for your organization.

**Is this about Cyber Verification Program access levels?** Those need a further action from the customer, who enables them profile by profile on the program's page in the portal. A level turned on for one linked profile has to be turned on again for another. Anthropic must also allow that level for your platform, or it won't apply.

**Do the requests go through Amazon Bedrock or Claude Models on Google Cloud (Google managed)?** On these two platforms, the AWS account or Google Cloud project sending the requests must be linked as well. Without that link, Anthropic can't match the IDs in those requests to your user profiles, so the profile's programs have no effect on them. You can't undo a cloud link yourself, so if the account or project already has access of its own, consult your Anthropic account team first.